**Finance won't approve a higher cost per task for our Claude API agent until they see numbers. Which figures from the latency search do I show them?**

Show both results of the measured latency search, the staged comparison of speed changes on your eval. One result is the fastest eligible configuration that costs no more per task than the baseline, your current setup. It shows what the changes deliver with no money added. The other is the fastest eligible configuration within the agreed cost limit per task. The gap between the two is what the extra dollars buy. Recommend one and say what would change that choice; the decision belongs to whoever requested the search, who may pick another configuration.